**Troubleshooting stdio MCP servers in Claude Code plugins**

The stdio troubleshooting advice in the plugin-dev mcp-integration reference covers two failures of a local MCP (Model Context Protocol) server. If the server won't start, the steps are to check that the command exists and is executable, verify that file paths are correct, check permissions, and review the `claude --debug` logs. If communication fails, the steps are to ensure the server uses stdin/stdout correctly, look for stray print or console.log statements, and verify the JSON-RPC format.